Claude Fable 5 running at `medium` effort reached the same accuracy as it did at its default effort, for about 70% to 87% of the default's cost. Anthropic measured this on WideSearch, DeepWideSearch, BrowseComp and GDPval, and on none of the four did the default buy anything measurable over `medium`. Effort is the level a developer selects per request on Claude Platform to trade cost against intelligence. The finding is tied to Claude Fable 5 and these benchmarks, so it needs confirming on a developer's own tasks.